**`disableEssentialTelemetry` and `disableNonessentialTelemetry` in server-only deployments**

`disableEssentialTelemetry` and `disableNonessentialTelemetry` normally turn off crash reporting and product analytics in Claude Desktop on third-party (3P). Neither key applies in a deployment that runs every session on a server and none on the device. There, the app sends Anthropic no crash, error, or performance reports and no product analytics. One indirect path exists: if the server sends Anthropic a usage report and accepts counts from the app, the app hands the server counts of its starts and failures, and the totals are included in the report.